**Helpers are done but sitting idle waiting for instructions. How to dismiss?**

Have the lead agent call `kill_subagents` with their names. In the async subagents pattern of the Claude Cookbook recipe "Async multi-agent orchestration" (June 2026, Python SDK with asyncio), helpers call `wait_for_message` after reporting, so they keep waiting until the lead releases them. One call can cover several helpers, as in the sample run with `claude-opus-4-8`:

```
[lead] kill_subagents({'subagent_ids': ['helper1', 'helper2', 'helper3']}) → cancelled: helper1, helper2, helper3
```

The handler cancels each named helper's asyncio task and sets its status to `done`. `subagent_ids` needs at least one entry, and if none of the names match a running helper, the result is `no matching active helpers`.